`worktree.sparsePaths`, the Claude Code setting that lists which directories a new git worktree checks out, can be placed in two files. Commit it to `.claude/settings.json` when everyone working in the directory needs the same paths. Use `.claude/settings.local.json` for paths only you need. The lists merge across scopes, which means the local file can add paths to the committed list but cannot remove any of them.